Logs for a recipe-scaling service record a timestamp and the prompt for each Claude API call. When the team wanted to raise one odd call with Anthropic, they had nothing in those logs that identified the request itself.

The identifier they need is the `request-id` response header. The Anthropic Java SDK exposes it through the `requestId()` method on raw responses. Adding `withRawResponse()` before `create(params)` changes the return type to `HttpResponseFor<Message>`, a class in `com.anthropic.core.http`, and `requestId()` yields an `Optional<String>`:

```java
import com.anthropic.core.http.HttpResponseFor;
import com.anthropic.models.messages.Message;
import java.util.Optional;

HttpResponseFor<Message> message = client.messages().withRawResponse().create(params);

Optional<String> requestId = message.requestId();
requestId.ifPresent(id -> System.out.println("request-id: " + id));
```

With the value written to each log line, the team can include that ID whenever they report a request to Anthropic.